**Q: My Claude Code slash command leaves `${CLAUDE_PLUGIN_ROOT}` as literal text instead of turning it into a path. Where do I start?**

`${CLAUDE_PLUGIN_ROOT}` is a special environment variable that resolves to the absolute path of a plugin's directory. The plugin-features reference of the command-development skill, part of Anthropic's plugin-dev plugin in the GitHub repository anthropics/claude-plugins-official, lists three checks for when it does not expand. First, make sure the command is actually loaded from a plugin. Second, check that bash execution is allowed for the command. Third, verify that the syntax is exactly `${CLAUDE_PLUGIN_ROOT}`. A command written the way the reference shows looks like this:

```markdown
---
description: Run custom linter from plugin
allowed-tools: Bash(node:*)
---

Lint results: !`node ${CLAUDE_PLUGIN_ROOT}/bin/lint.js $1`
```